**Q: New to the Anthropic Python SDK. After `client.messages.create`, how do I get Claude's reply as one string?**

Loop over `response.content` and keep only the blocks whose `type` is `"text"`. The Claude Cookbook recipe "Using Haiku as a sub-agent" (published March 13, 2024) does it this way after its call to Claude Opus 5.5:

```python
response = client.messages.create(model="claude-opus-5-5", max_tokens=4096, messages=messages)
generated_response = "".join(block.text for block in response.content if block.type == "text")
print(generated_response)
```

Here `client` is an `Anthropic()` client and `messages` is the list of messages you are sending. The condition `block.type == "text"` filters the content blocks so that `.text` is read only from text blocks, and `"".join(...)` concatenates those pieces, with nothing inserted between them, into the string `generated_response`.